**Checklist: revisiting the advisor nudge when you change executor models**

An agent built on the advisor tool (beta, Claude Messages API, header `advisor-tool-2026-03-01`) has two models: the executor, which generates most tokens, and the advisor, which supplies strategic guidance on request. Some agents also send a nudge, a short user message telling the executor it has not yet consulted the advisor. Swapping the executor changes whether that nudge belongs in the loop. Go through these items before shipping the swap.

- [ ] **Moving to a Haiku executor?** The nudge is meant for Haiku executors that skip the advisor in their first turn. Anthropic measured a gain of roughly 7 percentage points in task pass rate on Claude Haiku 4.5.
- [ ] **Moving to an Opus executor?** Delete the nudge. In Anthropic's testing, Opus pass rates dipped slightly with it.
- [ ] **Moving to a Sonnet executor?** Expect no measurable change in pass rate, based on Anthropic's tests. The reminder still alters behavior: 74 percent of Sonnet attempts nudged at turn 2 called the advisor straight away. If you keep it, schedule it relative to the turn at which the executor normally makes its first call.
- [ ] **Does the system prompt urge restraint?** Wording such as "reserve the advisor for genuine uncertainty" contradicts the nudge, so drop the nudge entirely.
- [ ] **Does the workload mix easy and hard tasks?** The nudge raises the call rate and can send trivial tasks to the advisor for nothing. Raising `NUDGE_TURN`, the assistant turn before which the reminder goes in, to 3 lets two-turn tasks finish first. Alternatively, send it only when a task-complexity signal you already compute says the task is hard.

The Sonnet and Opus findings were reported for those families rather than for specific versions.